Two levers went untested on a travel-itinerary builder that calls the Claude API, and the developer wrote "too expensive" beside both. The causes differ: one lever would raise the cost of every itinerary past what the founder accepts, while the other was still waiting when the testing money ran out.

The options table of a measured latency search, where many changes are weighed on an eval, keeps these as separate reasons for "not tried". "Above your cost limit" refers to the cost limit per task, and the entry shows the lever's price. "Out of budget" refers to the budget for measuring, which is set in dollars and time. The first lever takes the first reason and the second lever takes the second. These are two decisions made with the plan, and a budget for measuring is not a cost limit per task.